The **Enable artifact connectors** toggle in claude.ai reaches two kinds of artifact. It governs connector calls from the interactive pages that Claude Code publishes from a session, and it also governs connector calls from artifacts created in claude.ai conversations. A connector call is a request for data that an artifact makes through an MCP connector. Owners on Team and Enterprise plans find the toggle under **Organization settings > Capabilities**.